**I've been reading through Anthropic's research-agent demo. My understanding is that `/research` fans the work out to subagents and gives each one a range for how many searches to run. Is that right?**

Yes. In the Parallel Research step of the `/research` command in the claude-agent-sdk-demos repository, Claude is told to spawn researcher subagents for each subtopic. A researcher is the demo's specialized agent that gathers information from the web. The command file says "Each researcher should conduct 3-7 web searches", and it directs the focus to "authoritative, recent sources (2024-2025)". The subtopics come from the preceding step, which asks for 2-4 of them. Parallel Research is the second of the five steps in `research-agent/.claude/commands/research.md`.